The trade-study-report skill in Anthropic's Claude for Manufacturing plugin requires a citation for every score in a trade-study matrix, stating that "A score with no citation is an assertion." The form of the citation depends on where the score came from. One drawn from the variant manifest of the `design-space-explore` skill cites the variant ID and the `properties` or `analysis_results` field it was read from. One drawn from a simulation report or from test data cites the document and the specific result inside it.